Some venues that license a wedding-planning assistant didn't qualify for the vendor's safeguards offering, so they run in a workspace of their own. The developer now wants to give them a model that requires 30-day data retention and is unsure which storage option to pick.

The answer in the Claude Console is the **Anthropic managed** card, the option for storage that Anthropic runs. It applies in a Claude Platform workspace that has Enterprise Frontier Safeguards (EFS) off and Human Review on, which is the separate workspace that a company offering EFS creates for customers who aren't eligible for it. Human Review is an Anthropic team's review of what safety monitoring finds. In that workspace, any model that requires 30-day data retention needs the card, so the developer selects **Anthropic managed** before moving the venues to such a model.